**We're on an older Claude Code build, and installing a second mod wiped out my mod's drawing above the prompt. I thought each mod had its own row?**

Separate rows apply from v2.1.323. Before that release, all mods shared a single drawing in the band above the prompt. If a mod ran before yours and returned a tree that left out the result of `next(e)`, its tree replaced your drawing.

You can update Claude Code, or ask that mod's author to keep later mods' drawings by placing the result of `await next(e)` among the children of a `Box` in its tree. That `Box` and any `Box` around it must not have a `width`, `height`, `minWidth`, `minHeight`, `position`, `top`, `left`, `right`, `bottom`, `display`, or `overflow` prop, so the tree stays valid.